Five situations trip up a basic Python loop that streams a Claude Managed Agents session once and answers custom tool calls: the stream drops, the process restarts, a tool throws an error, an event fails to send, or an interrupt closes a call ahead of its tool starting. All five are handled by the reference custom tool loop, an async client built on `AsyncAnthropic(max_retries=10).beta.sessions`.